Priya writes the guidance Claude follows in her design agency's Slack workspace. The combined text contains paragraphs she never wrote, and she asks which levels contributed them and in what order.

Instructions add up: the text of every settings level that sets them is joined, broadest first. For that reason, in the Anthropic Terraform provider's `anthropic_beta_claude_tag_slack_workspace` data source, `sources.instructions` is an Attributes List, while the other `sources` members (`enabled`, `environment_id`, `guest_policy`, `model`, `reply_mode`) are single Attributes. The list names every settings level that contributes text to `instructions`, broadest first, in the order their text is joined. It is empty when no level contributes.

```hcl
data "anthropic_beta_claude_tag_slack_workspace" "agency" {
  id                = var.workspace_id
  include_inherited = true
}

output "instruction_levels" {
  value = data.anthropic_beta_claude_tag_slack_workspace.agency.sources.instructions
}
```

The first entry corresponds to the opening text Priya sees. The provider is in public beta, so breaking changes are possible.